Summarized thinking output on a Claude API request takes two choices in the beta Rust SDK: the kind of thinking (adaptive) and the way it is displayed (summarized). One chained call on an existing `MessageCreateParams` value expresses both. The display mode is `ThinkingDisplayMode::Summarized`, it is set on `ThinkingConfigAdaptive::new()`, and the result is handed to `params.thinking(...)`. Not every model takes the same thinking settings.

```rust
use anthropic::types::messages::{ThinkingConfigAdaptive, ThinkingDisplayMode};

let params = params
    .thinking(ThinkingConfigAdaptive::new().display(ThinkingDisplayMode::Summarized));
let message = client.messages().create(params).await?;
```

Here `client` is an `anthropic::Client`, such as one from `Client::from_env()`.